**Force one model for all agents in a Claude Code dynamic workflow. How?**

Set the `CLAUDE_CODE_SUBAGENT_MODEL` environment variable. It overrides the model of every agent in the dynamic workflow at once. A dynamic workflow is a run in which Claude writes a JavaScript script that spawns many subagents. Without the variable, each of those agents uses your session's model by default, and the script may route individual stages to other models, which you steer from your prompt. Use the prompt when you want different models for different stages, such as a cheaper one for extraction, and use `CLAUDE_CODE_SUBAGENT_MODEL` when you want a single override for all agents.